A wedding-planning assistant finishes its reply and waits for the couple to answer. The developer sees that the guest-list note it just edited is already in the store. A note it deleted is still there, though, and a vendor update made from another session has not appeared in the sandbox.

This is the idle behavior of an SDK worker, `EnvironmentWorker` in Python, TypeScript or Go, in a self-hosted sandbox for Claude Managed Agents (beta). As the session goes idle, the worker uploads changed memory files right away. That step is upload only: it downloads nothing and deletes nothing.

Regular syncs of the memory store are checked after sandbox tool calls. With no tool calls happening, nothing more syncs until the final sync, which runs when the session ends or remains idle for the worker's idle limit, 60 seconds by default.